# Plan availability of Claude Docs, Claude Slides, and Claude Design

Claude Docs, Claude Slides, and Claude Design are available on six Claude plans: Free, Pro, Max, Ultra, Team, and Enterprise. Enterprise plans have their own timing, because the three turn on by default there on October 15, 2026. An Enterprise owner can switch them on ahead of that date in Organization settings > Artifacts, found at claude.ai/admin-settings/artifacts.